**Connecting a connector your organization already added**

Team and Enterprise plans split the work on connectors (MCP servers set up on claude.ai): an Owner can add them for the organization, while members do the connecting. A member whose organization already has a connector at a given address either signs in on the page that opens or connects it at claude.ai/customize/connectors. Claude Code identifies this case by comparing the address with the organization's connectors and the connector directory, a check made by `claude mcp add --web` in v2.1.332 or later.